A naming review at a tutoring marketplace proposes `lessons-link` for the Helm release that connects Claude to the booking tools. The name is short and descriptive, and nobody sees a downside.

There is one. With MCP tunnels in Claude Enterprise, a Helm release name for the tunnel stack should contain `mcp-tunnel`. When it doesn't, the names of the Deployment, the Secret, and the Job start with `<release-name>-mcp-tunnel`, which here would be `lessons-link-mcp-tunnel`. Anthropic's documented MCP tunnel commands then fail to find those objects. A name that keeps the string, such as `mcp-tunnel-3`, avoids the mismatch. If an install named exactly `mcp-tunnel` already exists, the marketplace shouldn't reuse that name, because doing so can replace the running stack. For the new install, its own name goes into each command in place of `mcp-tunnel`.